Behind some gateways, Claude Code keeps the conversation cached while its appended system context block, which carries things like file-change notices, is billed as uncached input. This happens after Claude Code relocates its cache marker from that block to the last conversation message and sends the request again, an arrangement that lasts until the program exits. The trigger is a gateway rejection with status `400` that names `cache_control`.